# When the API rejects the account or organization behind a Claude Code credential

A recently revoked credential, a disabled organization, an organization that removed someone's access, and a deactivated account all lead to one response from Anthropic. In each case the API accepts the credential's format and turns down the account or organization it belongs to, so token expiry can be ruled out. The credential involved may be a saved login or an approved `ANTHROPIC_API_KEY`. Claude Code displays the failure as `Please run /login · API Error: 401 Invalid authentication credentials`.